**Will the hash marks and backticks show?**

A technical writer named Tomás is drafting help text for his team's Claude Code mod, code that draws its own interface inside Claude Code. He plans to strip out the `#` signs and backticks first, because he expects them to clutter the screen.

He can leave them in if the mod draws the text with the `Markdown` element, which formats its `text` prop the way Claude's replies are formatted. A heading appears in bold, and its `#` marks are not shown. Inline code appears in color, with no backticks around it. A quote appears in italics, with a bar along its left side.

```javascript
Markdown({ text: '## Setup\n\nRun `/gallery` first.\n\n> Save the file' })
```

This JavaScript draws a bold Setup, a colored /gallery, and an italic Save the file beside a bar.